`rate_limit_error` with status 429 and `overloaded_error` with status 529 are the two schema compilation errors for Claude structured outputs requests that carry a JSON output schema. Both arrive before Claude runs. The 429 has the error code `schema_compilation_rate_limit_exceeded` and means the organization spent its share of compile time. The 529 means the API is busy compiling schemas. Amazon Bedrock and Claude Models on Google Cloud (Google managed) are exceptions: there, spent compile time produces a 529 error in place of the 429.